To save a request to management, a developer at a book publisher tries reusing the token from the editorial team's connection for a second one that serves the royalties tools.

Claude Enterprise MCP tunnels don't permit that shortcut, because each token works for one tunnel. The royalties tunnel needs its own. Connect tokens and setup tokens are created in claude.ai by an Owner or Primary Owner, who also selects the lifetime: 90, 180, or 365 days for a connect token, and 1 or 7 days for a setup token.

The developer should ask an Owner for tokens for the new tunnel and say which lifetimes suit the project. A single tunnel can hold at most 20 connect tokens and 20 setup tokens, and every token counts toward its maximum until it's revoked, even after expiry.